Defining a command's text inline, without a separate file, is possible in a Claude Code plugin manifest (`plugin.json`) through the object form of `commands`, which maps a command name to `content`, or to `source` for a file. The key also takes `.md` files or directories of them, and setting it turns off the default `commands/` scan. Agent definitions are stricter: `agents` needs individual `.md` files, never a directory, and likewise supersedes the default `agents/` scan.

```json
{
  "name": "deploy-tools",
  "commands": {
    "about": {
      "content": "Explain what the deploy-tools plugin provides.",
      "description": "Describe this plugin"
    }
  }
}
```